A session that keeps running after one request for advice fails may have hit a model combination that is no longer valid. Claude Managed Agents (beta) rechecks the agent's model against its advisor model whenever a consultation begins, and a failed check there costs only that consultation. Earlier on, the same mismatch is fatal to the request: saving the agent or creating a session returns a 400 validation error. These checks all concern the `advisor` setting in the `multiagent` block, which Amazon Bedrock doesn't offer.